**Two ways a primary endpoint qualifies when efficacy is the goal**

When a trial is designed to establish efficacy, its primary endpoint, the measure used to conclude that the study met its objective, should meet one of two conditions. Either it measures a therapeutic effect that is clinically meaningful, or it has a demonstrated ability to predict clinical benefit. This guidance belongs to the NIH/FDA clinical protocol template that the clinical-trial-protocol skill includes in the anthropics/healthcare GitHub repository.